**One line to stop reprocessing an interview-practice chat**

Daniel has a Python app in which job seekers rehearse interviews with Claude Opus 5.5. He wants earlier exchanges reused on later requests, and he wants proof that it happens. Automatic caching on the Messages API needs one top-level argument, `cache_control`, in the Anthropic Python SDK:

```python
import anthropic

client = anthropic.Anthropic()

messages = [
    {"role": "user", "content": "Ask me a practice interview question."},
]

response = client.messages.create(
    model="claude-opus-5-5",
    max_tokens=4096,
    cache_control={"type": "ephemeral"},  # turns on automatic caching
    system="You are a helpful assistant that remembers our conversation.",
    messages=messages,
)
print(response.usage)
```

Here `messages` holds the whole conversation so far, and `cache_control` goes into every request. Printing `response.usage` shows the token counts, including `cache_read_input_tokens` and `cache_creation_input_tokens`. Both show 0 until the request reaches 512 tokens, the minimum on Claude Opus 5.5, counting the system prompt.